Diego's automation at a publishing house writes "done" to a spreadsheet after each person is taken out of a group, using values it remembered from before the call. He would prefer to log what the server confirmed.

The Claude API's Remove RBAC Group Member endpoint, available to Claude Enterprise organizations only, supplies that confirmation. A call to `DELETE /v1/organizations/rbac_groups/{rbac_group_id}/members/{user_id}` returns a `BetaDeletedRBACGroupMember` object, and a 200 response looks like this:

```json
{
  "rbac_group_id": "rbac_group_012rppKaSVsmTo6NqRDXQXNF",
  "type": "rbac_group_member_deleted",
  "user_id": "user_01WxYzAbCdEfGhJkMnPqRsTu"
}
```

Diego can check that `type` equals `rbac_group_member_deleted`, then copy `rbac_group_id` and `user_id` from the body into his spreadsheet. Groups provisioned by an identity provider (source type `"scim"`) will not produce this result, because their membership cannot be modified via the API.